**Thresholds of the near-limit notice in Claude Desktop**

The near-limit notice above Claude Desktop's message box warns users on an LLM gateway as they approach a limit. In version 20.3155.0 or later, each limit has its own threshold:

* 5-hour limit: 90%
* Weekly limit: 75%
* Spend limit: 75%, and again from 95%

A user who has passed these shares on several limits gets the notice for the limit that they're closest to. Versions before 20.3155.0 show the notice from 75% of any limit, and again from 95%.